**What to do when steady-state Claude API spend is material**

Once a product's ongoing Claude API bill has become significant, request-level tuning is not the only avenue worth exploring. A committed-use discount, for example, is not something a developer can switch on through an API parameter. It belongs to commercial pricing, along with workspace spend limits. Customers with material steady-state spend should raise these topics with their Anthropic account team.